Diego is sketching screens for a music academy's Windows lesson app. He wants one screen where students check their camera before class, a large area showing whoever is talking, and a tile that always shows the teacher. He asks whether Zoom offers building blocks for all three.

The Zoom Meeting SDK for Windows does, in Custom UI mode, where an app provides its own meeting window. According to the partner-built Zoom plugin in anthropics/knowledge-work-plugins, there are three types of video element, meaning a render slot inside the video container:

- `VideoRenderElement_ACTIVE`, the active speaker element, follows whoever is currently speaking.
- `VideoRenderElement_NORMAL`, the normal element, shows a specific participant's video.
- `VideoRenderElement_PREVIEW`, the preview element, shows the local camera before joining and is used for pre-meeting camera setup.

Diego's camera check maps to the preview element, the large area to the active one, and the teacher's tile to a normal one. He passes the type to `pContainer->CreateVideoElement(&pElement, type)`.